Ana manages infrastructure for a database service. Her load balancer needs to send each AI tool request to the right regional cluster, and today it does so by opening and parsing every JSON request body to find the region argument.

The Model Context Protocol (MCP), specification version 2026-07-28, has an extension property for this: `x-mcp-header`. A server uses it to mark tool parameters whose values get copied into HTTP headers when the Streamable HTTP transport is in use. Intermediaries such as load balancers, proxies and WAFs can then route and process requests by those values with no body parsing. Ana asks the server developers to add `"x-mcp-header": "Region"` to the region property, which yields an `Mcp-Param-Region` header.

One warning applies: intermediaries can see header values. Server developers SHOULD NOT put `x-mcp-header` on sensitive parameters, including passwords, API keys, tokens and PII.